The competitive-brief skill in Anthropic's product-management plugin defines the competitive set at four levels: direct competitors, indirect competitors, adjacent competitors and substitute solutions. Direct competitors are products that solve the same problem for the same users in the same way. Customers actively evaluate them against the team's product, and they appear in deals, in customer comparisons and in review site matchups.